With a 30-minute conference slot, ten minutes of it reserved for audience questions, a marine biologist wants to know how many slides to prepare. His current draft has 35.

The rule of thumb in the pptx skill, Anthropic's set of presentation instructions for Claude in the anthropics/skills GitHub repository, is to size a live deck to the talk. It allows about 1.5 to 2 minutes per slide and leaves time for questions if there will be any.

Taking out the ten minutes for questions leaves 20 minutes of speaking. At 2 minutes per slide that is 10 slides, and at 1.5 minutes it is about 13, so the 35-slide draft is far too long. The figure applies to decks presented live, where a speaker narrates each slide.